**Claude availability in Southern Europe**

Claude is available in sixteen Southern European locations: Albania, Andorra, Bosnia and Herzegovina, Croatia, Greece, Italy, Malta, Montenegro, North Macedonia, Portugal, the Republic of Cyprus, San Marino, Serbia, Slovenia, Spain and Vatican City. They belong to the list of supported locations for Claude that Anthropic keeps in the Claude Help Center.